Only the person at the browser can fix a wrong sign-in during Linked billing approval (Claude API, beta). If a personal Claude account is active where a work account was intended, the approval page displays the signed-in account and offers a way to switch. A signed-in person may also be asked to sign in once more. The developer's app has no control over the choice, even through the OpenID Connect parameters `prompt=select_account` and `login_hint`, which don't change it.